**Q: Our sign-up form loses people at the password step. Is there a way for someone with a Claude account to skip it, and does it work when they come back later?**

The feature you want is called Signing in with Claude, and it covers both moments. A new user can sign up for your product with their Claude account, and a returning user can log in with that same account, so nobody has to invent a new password for you.

It's powered by Claude Platform OAuth, which lets people approve a product's requests using their Claude account. That service is in beta: endpoints, parameters, and behavior can change, and it might not be suitable for production use.